# Anatomy of a Notion Block

The body of a Notion page is built from blocks. The Notion API reference in the notion-api skill of Anthropic's claude-tag-plugins repository gives every block the same outer fields: `object: "block"`, `id`, `type`, `has_children`, `created_time` and `last_edited_time`. One more key holds the payload, and its name repeats the value of `type`. A quote's content therefore sits under `quote`, and a toggle's content sits under `toggle`.

## The text family

Five block types use the identical payload `{rich_text, color, children?}`, where `rich_text` is an array of rich-text objects and the question mark means optional. They are `paragraph`, `bulleted_list_item`, `numbered_list_item`, `toggle` and `quote`. Nesting one list item under another produces a sub-item, and a toggle's children are the content that is hidden or shown.

Two relatives add a single field. A `to_do` adds `checked`. A `callout` adds `icon`, which takes the form `{emoji}` or `{external:{url}}`.

## Headings

There are three levels, `heading_1`, `heading_2` and `heading_3`, and each takes `{rich_text, color, is_toggleable}`. A heading that is toggleable can have children.

## Code and mathematics

A `code` block has the payload `{rich_text, language, caption}`. The named languages are `bash`, `python`, `javascript`, `json`, `sql` and `plain text`, with about 60 more available. An `equation` block has no `rich_text` field. Its payload is `{expression}`, and the expression is written in KaTeX.